**Response to adding a Claude Tag credential**

The add-credential request of the Claude Tag API (beta, Claude Enterprise plan), `POST /v1/organizations/claude_tag/bundles/$BUNDLE_ID/credentials`, answers with the new credential's `id`. A credential is a secret stored in a bundle so that Claude can call a service without seeing it. The `id` is required for changing the credential later, so save it. The secret itself is never included in the response.